**Q: Customer is linked and billing works through our service account. OK to leave their old Claude API key in our secrets vault as a fallback?**

The move isn't finished until that key is gone. Switching a customer from their own API key to Linked billing has three steps. You link them and store the `connection_id`. You bill their requests as your operator service account with `bill_to: "user_profile"` in `billing_policy`. Last, you delete the API key that you stored for them and tell the customer that you deleted it.

You've done the first two, so both parts of the third remain: the deletion and the message to the customer. Linked billing is a feature of Claude Platform OAuth, a Beta Service that can change during the beta and might not be suitable for production use.